A team running a warehouse inventory assistant moves to Claude Sonnet 5.6, and the request that used to require a stock lookup now fails with a 400 error. Claude Sonnet 5.6 rejects forced tool use, meaning the `any` and `tool` types of `tool_choice` in the Claude Messages API.

Every alternative begins the same way: keep `tool_choice` at `auto`, which is already the default when tools are provided. All Claude models accept it. It also leaves Claude room to think or to explain itself ahead of a call, whereas a forced response opens directly with the `tool_use` block.

From there the team picks by goal. They can ask for the tool in a `user` message to prompt a particular call, turn on strict tool use for inputs that match the schema, or use structured outputs for a reply in a fixed JSON shape.